A museum audio-guide company has an itinerary agent whose model version and instructions both date from launch day. The developer suspects money is leaking but is unsure whether to touch the model, the prompt or both.

Claude Platform has a lever for each. A prompt audit, which reviews the prompt against the model now running, saved 14% on both upgrades Anthropic tested. It had no quality cost, brought a gain on one, and ran faster through fewer tool rounds.

Upgrading the model saved up to 40% on typical workloads and up to 87% per solved task on a coding benchmark, at neutral latency. SWE-bench Pro and Terminal-Bench 3 showed no loss, with a gain on most upgrades. The exceptions matter: two upgrades cost more in some tests, and Claude Fable 5.2 scored lower on one research benchmark. The upgrade should therefore be tested on the company's own tasks before switching.